**New here. If I show up to a Model Context Protocol group, what can I actually do? Are there ranks?**

SEP-2149, a Final process proposal created 2025-01-15, defines four participation levels for MCP groups. An Observer is anyone interested in following the work, with read access, the option to attend meetings and limited discussion participation. A Participant actively contributes to discussions, can propose agenda items and can take part in async votes. A WG Member is a sustained contributor with demonstrated expertise and is counted for quorum, which applies in Working Groups only. The Lead, called a Facilitator in Interest Groups, provides operational leadership by setting the agenda, facilitating and escalating. Simply following a group's work makes you an Observer.